Halfway through modelling customers and orders, a backend engineer needed to check how Prisma expresses relations, and she did not want to scroll through pages about unrelated features to find it. The Context7 plugin for Claude Code, maintained by Upstash, includes a tool named `query-docs` that fits this need. It fetches documentation for a specific library and ranks the results by relevance to the user's question. For her question about relations, the ranking is based on what she asked. `query-docs` is one of two tools that the plugin makes available; the other, `resolve-library-id`, searches for libraries and returns Context7-compatible identifiers such as `/vercel/next.js`, together with available versions.